Realistic expectations and an emphasis on process take the place of overselling performance in a proposal to a prospective investment client. Every such proposal carries disclaimers, such as a statement that projections are hypothetical and one about past performance. References to the prospect's own circumstances keep it from reading like a template. Anthropic lists these as important notes in the investment-proposal skill of its GitHub repository anthropics/financial-services.